Not every token tied to a retired cluster or host of a Claude Enterprise MCP tunnel should be revoked right away. If a second install connects with the same connect token, that token stays until the final removal step is done and you have replaced it on the second install. The ones that do go are the retired install's own connect token and any setup token it received. Ask an Owner, who finds them by name on the tunnel's page.